**Q: After I connect a remote MCP server through the MCP connector, do its tools get special treatment? I figured Claude might call them under different rules than my regular tools.**

They get no special treatment. Once a remote MCP server is connected to the Claude API, the tools it exposes follow the same triggering behavior as any other tool available to Claude. Triggering behavior here means when Claude uses a tool. The fact that a tool is hosted on another company's server and reached over the MCP protocol doesn't give it separate rules for being called. What you already know about when Claude uses your other tools carries over to remote MCP tools.